**Is Claude Cowork only for company accounts? A coworker told me you need Team or Enterprise.**

Your coworker is mistaken. According to Anthropic's Claude Cowork product guide, Claude Cowork is available on five plans: Pro, Max, Ultra, Team, and Enterprise. Team and Enterprise are two of the five, so someone subscribed to Pro, Max or Ultra also qualifies. The guide's requirement is a paid Claude subscription, and those are the plans it names. One difference does apply to Team and Enterprise users: an admin may need to enable Claude Cowork for the organization.